Password prompts, the `less` pager and the `vim` editor share one trait: each waits for someone to type something on stdin. That trait makes them unusable when Claude requests shell commands and an application executes them in a persistent session. The same holds for every other command that pauses for stdin input. "No interactive commands" is the name of this limitation of the Claude bash tool.